**Q:** So, embarrassing story: my job crashed before it saved the IDs of the batches it had sent to Claude. Is there some way in Go to ask the API which batches exist, ideally without writing page-handling code myself?

**A:** Yes. The Claude Go SDK lists your Message Batches API batches through `ListAutoPaging`, which returns an auto-paging iterator:

```go
iter := client.Messages.Batches.ListAutoPaging(ctx, anthropic.MessageBatchListParams{Limit: anthropic.Int(20)})
for iter.Next() {
    fmt.Println(iter.Current().ID)
}
if err := iter.Err(); err != nil {
    log.Fatal(err)
}
```

The second argument is a `MessageBatchListParams` struct. Its `Limit` is written through the `anthropic.Int(...)` helper, as in `anthropic.Int(20)`, instead of as a bare number. Each ID that the loop prints can then go to `client.Messages.Batches.Get` or `ResultsStreaming`. Results stay available for 29 days after a batch is created.